`generateSignature` is the function that the RTMS example in the Zoom plugin for Claude calls to sign the signaling handshake, the first message sent on the signaling WebSocket. It takes four inputs: the client ID, the meeting UUID or session ID (`idValue`), the `rtms_stream_id` and the client secret. The same handshake sets `media_type: 9`, which requests audio (1) plus transcript (8).

```javascript
const idValue = payload.meeting_uuid || payload.session_id;

const signature = generateSignature(
  CLIENT_ID, 
  idValue, 
  payload.rtms_stream_id, 
  CLIENT_SECRET
);
```